**`cancel_by_effective` and `price_on_renewal`**

`cancel_by_effective` is a field in the renewal record that the saas-msa-review skill, part of the commercial-legal plugin in Anthropic's claude-for-legal repository, hands to the renewal-tracker skill. It holds an ISO date, worked out by taking `initial_term_end` and subtracting `notice_period_days`. A second field, `price_on_renewal`, is not calculated: it records the renewal price mechanism in the form the contract writes it.

```yaml
cancel_by_effective:            [ISO date — initial_term_end minus notice_period_days]
price_on_renewal:     [mechanism as written]
```